How hard it is in practice to end someone's employment in a given country can turn on protected-cause standards, social-selection rules in RIFs (reductions in force) and reasonable-notice common-law exposure. A company hiring there asks outside counsel about each of these, together with notice and severance obligations and the documentation standard to adopt from day one. These questions form the termination item of the briefing request drafted by the international-expansion skill in Anthropic's employment-legal plugin.